`CLAUDE_CODE_SUBAGENT_MODEL`, the environment variable that sets Claude Code's default model for subagents, agent team teammates, and workflow agents, ranks below two other choices. A model that Claude passes when it spawns the agent takes precedence over it. So does a `model` field in the agent's definition, even when that field says `inherit`. The order was different before v2.1.251, when the variable overrode both the per-invocation model and the definition's `model` field.